Type Design Analyzer is the agent in the PR Review Toolkit plugin that covers type design during a pull request review. It evaluates two things: type invariants and the quality of encapsulation. The plugin, listed in the claude.com marketplace, includes it as one of six specialized review agents.